**OnlineMeetingTranscript.Read.All and Transcript API access**

OnlineMeetingTranscript.Read.All is the permission that Claude's Microsoft 365 connector requests for reading Teams meeting transcripts, alongside OnlineMeetings.Read for online meetings. The permission alone isn't enough, because Microsoft by default blocks apps from transcripts whatever permissions they hold. A Teams admin opens Meetings > Meeting settings in the Teams admin center and turns on Microsoft Graph access under Transcript API access. Speaker attribution is a second setting, also off by default: the admin selects "Configure" and turns on Include speaker attribution.